# How administrators control Claude Desktop

Claude Desktop can be governed centrally. On Team and Enterprise plans, administrators do this through system policies: named keys such as `disableAutoUpdates` that are delivered to a computer and read by the app. The Enterprise plan has a second route, in beta, where owners set several of the same controls in Organization settings. That route needs no mobile device management (MDM) tool, unless the organization needs something that only an MDM key adds.

**macOS.** The app looks for its preferences in the domain `com.anthropic.claudefordesktop`. An administrator builds a configuration profile for that domain and pushes it to target machines or user groups with an MDM tool such as Jamf Pro, Kandji or Microsoft Intune. Users do not have to do anything for the settings to be managed.

**Windows.** Group Policy or Intune policies carry the settings. They can live at the machine-wide level (HKLM), which is the recommended place, or at the per-user level (HKCU). When both levels are configured, the machine level has priority. In practice the rule is strict: as long as `HKEY_LOCAL_MACHINE\SOFTWARE\Policies\Claude` contains any value, Claude Desktop does not read `HKEY_CURRENT_USER\SOFTWARE\Policies\Claude`.

**A side effect of any policy.** Once a single Claude Desktop policy key is set on a device, the Release channel setting is hidden and the device follows the Stable channel. A computer that was already on the Latest channel stays on its installed version until a newer Stable version comes out.